**Q: I wrote a rule allowing Playwright clicks through an MCP server, so auto mode in Claude Code will always let them through, right?**

Not since Claude Code 2.1.340. That release changed auto mode to block browser and simulator actions that come from MCP servers, Playwright clicks being the changelog's example, whenever auto mode's safety check flags them. The block applies even if a rule allows the action. Your allow rule therefore no longer guarantees that a click goes through: when the safety check flags one of these actions, auto mode stops it regardless of the rule.